# Code Review: Two Claude API Request Configurations

A pull request moved a summarization route to Claude Sonnet 5 and left a low-latency route on Claude Opus 4.6. These are the relevant request fields.

Summarization route:

```json
{
  "model": "claude-sonnet-5",
  "thinking": {"type": "enabled", "budget_tokens": 8000},
  "temperature": 0.2
}
```

Low-latency route:

```json
{
  "model": "claude-opus-4-6",
  "speed": "fast"
}
```

**Blocking: the `thinking` field.** The form with `type: "enabled"` and `budget_tokens` is manual extended thinking. Claude Sonnet 4.6 had it marked as deprecated, and Claude Sonnet 5 no longer has it, so this request gets a 400 error. Please delete the field. Claude Sonnet 5 uses adaptive thinking by default.

**Blocking: `temperature`.** Claude Sonnet 5 answers with a 400 error when a sampling parameter is set to a non-default value. The rule covers `temperature`, `top_p` and `top_k` alike, so swapping the custom temperature for a custom `top_p` would fail too. Drop the line, and check shared helpers that might add any of the three. The corrected fields reduce to:

```json
{
  "model": "claude-sonnet-5"
}
```

**Not failing, but misleading: `speed` on the second route.** Fast mode, requested with `speed: "fast"`, was removed for Claude Opus 4.6 on June 29, 2026. The request still succeeds, which is why a test that checks only for errors passes. It runs at standard speed and is billed at standard rates instead of premium pricing. Logging `usage.speed` from the response would show the speed that was actually used. If this route needs fast mode, migrate it to Claude Opus 4.8. Otherwise, remove the field so that the code reflects what happens.